When a whole-repository scan turns up a hard-coded credential, its job summary is cut down to the place, severity and CWE of each finding. The job summary is where the report appears, without suggested fixes. Readers can check its Coverage section for any folders that were set aside for having no product code, tests being one example, and adding code scanning tracks the findings as alerts. This is how the scheduled scan of the Claude Security plugin for Claude Code reports in GitHub Actions.